Passing a check at proposal time does not exempt a promotion from a second check when it is applied. The same double test covers other store limits, among them protected fields, campaign budget, restock size, and the largest allowed price move. An operator also sees a margin preview with any recommended price change or promotion, and the recommendation respects the store's limits. These limits are the guardrails of the merchant agent in Claude for commerce, the open-source blueprint for commerce agents on Claude.